**Q: Do I register an MCP server once with the Claude Messages API and then forget about it, or does it ride along with every call?**

It rides along. With the MCP connector (beta), which reaches remote Model Context Protocol servers, each Messages API request passes two matching pieces:

- The `mcp_servers` array holds server definitions, meaning the connection details: URL and authentication.
- An `mcp_toolset` entry in the `tools` array selects which tools of that server are enabled and how they are configured.

In a Python request, the pair looks like this:

```python
mcp_servers=[
    {
        "type": "url",
        "url": "https://example-server.modelcontextprotocol.io/sse",
        "name": "example-mcp",
        "authorization_token": "YOUR_TOKEN",
    }
],
tools=[{"type": "mcp_toolset", "mcp_server_name": "example-mcp"}],
```

Send both pieces on every request that should use the server.